On Claude Models on Google Cloud (Anthropic managed), Claude Platform on AWS, and Claude Platform itself, a company offering Enterprise Frontier Safeguards (EFS) to customers follows the same workspace-level rules for records of Anthropic personnel accessing its data. These rules override the general ones at any point where the two differ. The record is kept in the Compliance API, extends to everything the feature covers, and is named Access Transparency.